**Q: Can someone walk me through the pricing logic of cache refresh pings on Claude Fable 5.1? I'd like to understand it, not just copy a setting.**

A keep-alive request resends the unchanged prefix with `max_tokens: 0`, so it re-reads the 5-minute prompt cache. On Claude Fable 5.1 a cache read costs 0.025x the input price: $0.25 USD against $10 USD per million tokens at launch. Cache writes keep the standard multipliers, at $12.50 USD for 5 minutes and $20 USD for 1 hour. Re-reading is cheap, so the extra paid for 1-hour writes is the larger bill.

The exception in Anthropic's measurements was 45-minute pauses, where the keep-alive requests together cost more than that premium. The 0.025x ratio doesn't hold for every model.